In TypeScript, a custom driver for Claude's beta browser toolset hands over its required state report inside the constructor, where a Python driver would define the `_browser_state` method. The report is an object with `tabs` (all open tabs, each with `tab_id`, `title`, `url`, and `active`) and `state_changes` (what changed since the previous report). A function producing it is passed to the base class as the `browserState` option, and the subclass may declare its remaining options as `Omit<BetaBrowserToolsetOptions, "browserState">`.

```typescript
super({ ...options, browserState: () => ({ tabs, state_changes }) });
```

Here `tabs` and `state_changes` stand for values read from your browser wrapper.